`matter-briefing`, a skill in the litigation-legal plugin of Anthropic's claude-for-legal repository, gives Claude brief guidance on tone: "This is not marketing. Say what's known; flag what's not." It also says not to pad. When a matter was just opened and has thin history, the briefing will be short, and the skill regards that short length as correct.